Claude Code finds its way through a codebase much as a software engineer does, according to Anthropic's May 14, 2026 article on large codebases. It walks the file system, reads files, runs grep (a text search tool) to locate exactly what it needs, and follows references from one part of the code to another. The work happens locally on the developer's machine. No codebase index has to be built, maintained or uploaded to a server for this navigation to function.